Priya, a lawyer on a manufacturer's in-house team, subscribes to so many agency mailing lists that her inbox fills with speeches and announcements, and she worries that a rule change affecting company policy will get buried among them.

Anthropic's claude-for-legal GitHub repository includes the Regulatory Counsel Plugin, `regulatory-legal`, built for this problem. It watches regulatory feeds, diffs (compares) new regulations against the team's policy library and surfaces gaps between them. To keep the volume down, it learns the user's materiality threshold, meaning the line between what matters to that team and what does not, so it doesn't alert on every commissioner's speech.

For inputs, the plugin is wired for the Federal Register API, direct regulator feeds and CourtListener. Whatever it reports to Priya is a draft for attorney review, and she still makes the call.